On the thirtieth turn of a steady, well-cached chat on the Claude API, the write premium should apply only to what the last turn added. All the content accumulated before that should arrive as a cache read. This follows from how Claude's prompt caching bills writes: the charge covers the delta past the highest cache hit and nothing before it. That delta is the number reported as `cache_creation_input_tokens` in the response's `usage` object.